**Where to make the configuration change on each platform**

Moving a fleet of Claude Desktop computers to Claude Enterprise means editing whatever already delivers the Claude settings to those machines. Macs get the change through a configuration profile. Linux computers, on which Claude Desktop is in beta, read it from `/etc/claude-desktop/managed-settings.json`, a file owned by root. On Windows, `HKEY_CURRENT_USER` is the wrong location, and the update goes into a policy under `HKEY_LOCAL_MACHINE`.